# Before you click Save changes: predicting the outcome of an edit to a live app

Work through these questions before editing a live Linked billing app in the Claude Console. Linked billing belongs to Claude Platform OAuth, which is in beta.

**1. Does your organization have invoiced billing?** If Anthropic invoices your API usage, the edit saves with no domain check and no review, and you can stop here.

**2. What are you editing?** The name, logo, homepage, and redirect URIs each start a review by Anthropic. Only the homepage and redirect URIs can also bring up **Prove your domain**.

**3. Which domains will be checked?** All of the app's domains, whether or not you changed them. A domain is a hostname without its leading `www.`, and the app's own domain comes from its homepage, so `https://www.example.com` counts as `example.com`. The Console names each domain that none of your organization's proven domains covers.

**4. Is the redirect URI local?** URIs on `localhost`, `127.0.0.1`, or `[::1]` needn't be on the homepage's domain, and the Console doesn't check them. Editing one still sends the app to review.

**5. Can you get a DNS record?** The dialog box may display a message instead, such as one saying that your organization already has 20 domain names. You're blocked until it's resolved, and Anthropic support can help.

**6. Can new sign-ups wait?** From sending the change until approval, **Who can link** is back at **Test users only**. The **Test users** list returns with the people it held before, and you can add or remove names. Approval hides the list and reopens linking to any eligible customer.